The Linkly connector for Claude uses OAuth for authentication. A user connects it by signing in with Linkly, the link-management and analytics platform, and has no API keys to copy or paste. After that sign-in, Claude works with links, click analytics, custom domains and click webhooks within the user's authenticated Linkly workspace.